An engineer at a software distributor registers a client company with Anthropic and finds a value in the reply that she never sent:

```json
"access_type": "application"
```

She called Create User Profile on the Claude API, `POST /v1/user_profiles`, and left `access_type` out of the body. That optional field says how the platform uses the API for the entity. When a request omits it, the new profile gets the default, `application`, which means the profile represents an individual end-user of a product the platform builds on the API.

For a journaling app that registers its subscribers, the default fits. The distributor resells Claude access to this company, so the other value applies, and she has to state it in the create request body: `"access_type": "passthrough"`. For a `passthrough` profile, `name` holds that company's name.